# Status first, code second: reading Claude Tag API errors

A failed request to the Claude Tag API (in beta, for Claude Enterprise organizations only) always carries an HTTP status. Where one status has several causes, the response can also hold a more specific value in `error.details.error_code`. When a client meets a code that isn't in the documented list, it should handle the error by its status.

Two families of codes show how status and code fit together.

**Access errors** all use status `403`. One example is `organization_level_scoped_api_key_required`. It reports that the caller sent something other than an Enterprise Admin API key belonging to the organization as a whole, and the organization's primary owner is the person to ask for such a key.

**Settings and channel errors** use status `400`, with one exception. Among the `400` codes are these:

- `environment_archived` says that `settings.environment_id` names an archived environment. Naming an active environment resolves it.
- `slack_channel_enabled` says that the request tried to remove a channel whose own or inherited setting turns Claude on. The caller sets `enabled` to false on the channel and removes it afterwards.

The exception is `environment_not_found`, which arrives with status `404` and this message:

```text
settings.environment_id: names no environment the organization can use
```

This case shows why the code is worth reading. A developer who sees only `404` might suspect the channel or workspace ID in the request path. The code points elsewhere: the environment setting names no environment or runner pool that the organization can use there. The value to correct is `settings.environment_id`, and the ID in the path stays as it is.